**Q: I've always tidied up old turns in my chat history before resending it to Claude, fixing wording or slipping in new instructions. Is that a problem now that I use caching?**

Yes, for two reasons. On the Claude API, editing an earlier turn restarts the prompt cache from that point, because the cache only helps while the start of the prompt stays identical to what was stored. On recent models that support preserved thinking, such an edit can also get the request rejected.

To keep the cache, leave earlier turns as they are and only add to the end of `messages`. When you need to give the model new instructions partway through, append them as a mid-conversation system message instead of rewriting what came before.